Querying a database with Eloquent, managing routes, migrating a schema, and generating code specific to the framework are common workflows in Laravel development. A Claude marketplace plugin offers context-aware help with each of them, according to its listing. The link between the plugin and the Laravel project is direct and is made through Artisan commands, which are invoked with `php artisan`. That plugin is Laravel Boost, a development toolkit that runs as an MCP server.